**Setting the auto-compact window in Claude Code**

The auto-compact window is a Claude Code setting that controls when a session compacts. Setting it in your Claude Code settings opts you out of `auto`, the default size that Anthropic tunes per model. That is how you change compaction timing for non-interactive `claude -p` runs and for Agent SDK sessions, both of which use `auto` until you set a window.